**Recurring agent runs that ignore a revoked role**

An administrator notices that a recurring Claude agent job fired again after its owner's Google Cloud role was withdrawn. This is expected, since each run proceeds without rechecking whether the creator still has access. Ending the runs takes action on the deployment itself, which the administrator can pause, update or archive. The feature behind this behavior is scheduled deployments, a beta part of Claude Managed Agents on Claude Models on Google Cloud (Anthropic managed), the Claude API reached through a Google Cloud project.